`phone:read:list_users` is the base of the granular OAuth scope for the Zoom Phone "List phone users" endpoint, and it appears only in suffixed form. The Zoom plugin's `granular-scopes.md`, kept in Anthropic's knowledge-work-plugins repository, gives two options for that endpoint:

```
phone:read:list_users:admin
phone:read:list_users:master
```

No unsuffixed version is listed, unlike the scope for getting one user's profile, which is shown as plain `phone:read:user` too.